**We're picking a model for a new internal tool, and a teammate suggested Claude Opus 4.6 as "the latest Opus." Is that right?**

Your teammate's information is out of date. The current Opus model is Claude Opus 5.6. Claude Opus 4.6 was released on February 5, 2026, and its lifecycle status is now Active (legacy). Both words in that status matter: the model is still available and you can still call it, but it is no longer part of the current lineup. Anthropic recommends that developers on Claude Opus 4.6 consider migrating to Claude Opus 5.6, so starting your tool on Claude Opus 5.6 spares you that move later. If you already have code written for Claude Opus 4.6, Anthropic publishes a migration guide covering what changes between the two models.